`validate_repository` and `validate_archive` are the two marketplace validation endpoints in the Plugins API for Claude Enterprise organizations. Both check marketplace content before the marketplace is connected. Each is called with `POST`, and each sits directly under the `plugin_marketplaces` path with no marketplace ID in the URL.

```
POST /v1/organizations/plugin_marketplaces/validate_repository
POST /v1/organizations/plugin_marketplaces/validate_archive
```